**The `restock` skill in Anthropic's Small Business plugin**

Anthropic's Small Business plugin lives in the `small-business` folder of the anthropics/knowledge-work-plugins repository on GitHub. One of its skills, `restock`, turns what is actually selling into a reorder decision and carries that decision into the books. It computes sales velocity (how fast each item sells) and conservative stockout dates per item, sizes the reorder, and drafts the purchase order (PO) and the vendor email. It then stages a matching entry so that the bill can be matched against the PO on arrival. The skill states that no PO is sent and no vendor is emailed without the owner's approval.

The work is divided between two other skills that `restock` chains together. `inventory-planner` decides what to buy, and `ap-processor` stages what it will cost. The skill describes the gap it closes as "small and expensive": a reorder is worked out, the PO is drafted and the email goes out, but nothing is recorded anywhere. When the bill lands six weeks later, nobody can tell whether the price or the quantity was right.

An owner reaches the skill through ordinary language. It is meant for requests such as "what do I need to reorder," "am I going to run out," "restock," "we keep running out of filters," "draft a PO for my supplier," and "how much cash is sitting in the warehouse."

For data, `restock` runs on Shopify, Square, or an uploaded CSV of sales and stock. It deepens with QuickBooks, Gmail or M365, Calendar, and NetSuite. In Claude Code the plugin is installed with these commands:

```bash
claude plugin marketplace add anthropics/knowledge-work-plugins
claude plugin install small-business@knowledge-work-plugins
```